Who a Claude API request is for decides what a platform must set up. If the customer uses an Anthropic program through the platform (the Cyber Verification Program is one example), or receives zero data retention (ZDR) from it on certain models, that customer needs a user profile, the record that lets Anthropic tell their requests apart. Customers in neither group need one if Anthropic has told the platform that user profiles are mandatory for it.